Wei is about to add Claude to her startup's web app. So far she has stitched together code fragments from forums, and she now wants one long, structured course on calling Claude from her own software.

"Building with the Claude API" is the Claude Academy course for that subject. It appears in the "Build with the API" group at academy.claude.com/courses and consists of 67 lessons and 8 quizzes. It offers a completion badge. At 9 hr, it has the longest listed duration of any course in the catalog, ahead of "Claude on Google Cloud" at 8.5 hr, so Wei should spread it over several sittings. Three evenings of three hours each would cover the listed time.